**Text editor, code execution, bash and memory tools**

The text editor tool is an Anthropic-defined Messages API tool with which Claude views, creates and edits text files. The code execution tool runs Claude's Python and Bash code in a sandboxed container. The bash tool lets Claude request shell commands, which run in a bash session that keeps its state between commands. The memory tool gives Claude a directory of memory files for storing and reading information across conversations. Its SDK helpers, the memory tool helpers, handle the interface and tool-use loop, so your code supplies only the storage.